`skill://<skill-path>/SKILL.md` is the address at which a skill's required `SKILL.md` file can always be reached under SEP-2640, the Model Context Protocol Skills Extension created on 2026-04-23. Here `<skill-path>` is the `/`-separated path that locates the skill directory in the server's skill namespace. The skill's root directory has the URI `skill://<skill-path>`, which is the same string with the `/SKILL.md` suffix removed. That root URI carries no trailing slash.